An old admin key is still exported in the terminal of a developer at a car rental company. It belongs to the company's sandbox organization, and the next command links the production Amazon S3 bucket to a Claude workspace.

That key needs checking first. With customer-owned storage in Enterprise Frontier Safeguards (EFS, in beta), the first Admin API attach request that succeeds ties four things to the organization that the key or token belongs to: the bucket, its name, its KMS key, and its IAM roles. The Claude Console has the same consequence, because selecting the bucket for a workspace ties it to the organization that you're signed in to.

Treat the tie as permanent. Before attaching or selecting, confirm that this is the Anthropic organization whose workspaces will use the bucket.